Where a change lands in the prompt decides how much of the cache survives it. Claude API prompt caching matches on a prefix, so new text placed after the conversation history leaves the cached turns readable, while changed text in front of the history forces all of those turns to be processed again without the cache. Rewriting the top-level `system` field is the second case. The first case is what a mid-conversation system message provides: an entry with `role: "system"` appended to `messages[]`, available on supporting models and platforms and unavailable on Claude Sonnet 5.